A team lead at a software agency is browsing the Claude marketplace and comes across a plugin named after a service he has never used. Before suggesting it to his developers, he wants to know what the service behind it does and whether it handles only test mail or real mail as well.

The plugin is Mailtrap, and its Claude marketplace listing answers him. According to that listing, Mailtrap.io is "a comprehensive email platform that helps developers and teams test, debug, and deliver emails safely." The listing says it offers two kinds of service: email testing, which it calls the sandbox, and email delivery. So by the listing's own description, the platform covers trying out messages as well as actually sending them. The listing links to `https://mailtrap.io`, the platform's site.